# Design note: where the Google sign-in credential lives

This note covers in-app Google sign-in in Claude Desktop on 3P with Google Cloud's Agent Platform (formerly Vertex AI), the option where users sign in with their Google account from the app.

**At rest.** Signing in produces a Google refresh token. The app keeps it encrypted in the platform's secure storage: Keychain on a Mac, DPAPI on Windows. Once the token is stored, the sign-in page closes.

**In use.** The refresh token doesn't leave the app for a session. For every session, the app trades it at Google for a short-lived access token, and the session gets only that access token. Renewal happens in the background.

**What other processes see.** No credentials file is written, and the `GOOGLE_APPLICATION_CREDENTIALS` environment variable is not set. Three kinds of code therefore run without the app's sign-in:

- hooks that run on the device
- MCP servers that run on the device
- commands in Code sessions

Each of them uses the user's own `gcloud` credentials, if the user has any. A script in a Code session that calls Google Cloud is thus authenticated separately from the app's requests to Claude models.

**Earlier versions.** Releases before Claude Desktop 5.1231.0 handled the token differently: they wrote it to a file named `.gcp-credentials.json` in the folder of each session. Starting with 5.1231.0, the app removes those files when it launches, so tooling can't count on finding one.